# On-Call Runbook: A Managed Agents Workflow Run Reported an Error

**Scope:** Claude Managed Agents (beta, header `managed-agents-2026-04-01`). A workflow run executes a program, written by the session's agent, that runs other agents on session threads.

**First, confirm that a run existed.** The alert comes from `workflow_run.error`, which covers both errors of a run and starts that the server refused. A null `workflow_run_id` means that nothing started. Copy the error's `type` and `message` into the ticket, as the message is safe to log.

**Second, wait for the real ending.** With a run ID present, keep tracking until `workflow_run.status_ended`. If the run does end in error, its `result` repeats the error you already saw.

**Third, classify the error type.**

- `timeout_error` means the lifetime limit was reached. The agent can set this limit at the start of a run. Look for long pauses and slow client replies, because paused time and time spent waiting on your client both use up the lifetime.
- `thread_limit_error` means the workflow started more agents than its limit allows.
- `unknown_error` means the server was unable to continue, or one of the server's other workflow limits was exceeded.
- `program_error` means the workflow failed. Its code may have failed, or it broke a rule for workflows that isn't a limit. Otherwise a thread failed or couldn't be created, and the workflow let that end the run.

**Fourth, check whether the agent has reacted.** The agent usually gets a turn to read the ending. Expect a delay if the session is at its budget or the primary thread is waiting on your client, although async tools let the agent read the ending during a pending call. Following an interrupt, prompt it with a `user.message` or read `result` directly. An archived or terminated session gives the agent no turn.